A market-research firm's agent compiles long reports on the firm's own servers. The handler does the work directly inside the incoming request, and when that connection drops or times out, the half-finished job gets cancelled along with it.

For a webhook-triggered self-hosted worker in Claude Managed Agents (beta), Anthropic's sample Python handler separates the job from the delivery. It starts the queued work with `asyncio.create_task` and awaits it through `asyncio.shield(task)`, so losing the webhook delivery does not cancel the work item.

```python
task = asyncio.create_task(run_queued_work())
try:
    await asyncio.shield(task)
except asyncio.CancelledError:
    return {"status": "shutting down"}, 503
return {"status": "ok"}, 200
```

Here `run_queued_work()` is the handler's own coroutine that drains the queue and passes each item to the SDK's `handle_item()`. Finished work yields 200 with "ok", and `asyncio.CancelledError` yields 503 with "shutting down". Cancelling the task itself is left to the shutdown routine.